`topaz-video-upscale` is the Topaz video upscaling model described in the QuickDesign skill, part of the anthropics/claude-plugins-community repository on GitHub. Its entry lists the category `video_upscale`, the provider fal and the status post-pipeline, and it is meant to run after the final concatenation of a video's segments. The model raises generated video from 720p or 1080p up to 1080p or 4K. Pricing is per second of video, and an optional multiplier applies when 60fps output is requested.